**Worked example: summarizing a quantum computing session**

Suppose you start the research-agent demo from Anthropic's repository anthropics/claude-agent-sdk-demos and give it the request that its README suggests.

```bash
uv sync
export ANTHROPIC_API_KEY="your-api-key"
uv run python research_agent/agent.py
```

You ask: "Research quantum computing developments in 2025". The Lead Agent splits this into 2-4 subtopics and spawns Researcher subagents in parallel, each of which saves its findings to `files/research_notes/`.

To condense those notes, the demo provides the `/summarize` slash command. Its definition lives in `research-agent/.claude/commands/summarize.md`, where the frontmatter describes it as "Summarize all current research findings". The instruction has Claude read every note in `files/research_notes/` and write an executive summary from them.

In this session, the summary would begin with the Executive Overview, a single paragraph. That paragraph would identify quantum computing developments in 2025 as the subject researched, give the key findings at a glance and finish the job with a bottom-line takeaway.

At the other end sits the Source Quality Assessment. There Claude is asked to name the most reliable of the sources that the research turned up, to note any questionable ones, and to state an overall confidence level. Reading the first paragraph together with that confidence level tells you both the conclusion and how firmly it is supported.

Formatting is delegated. The command directs Claude to hand professional formatting of the summary files to the report-writer subagent.